Whether to invest in judgment and creative direction or in technical skill at running AI systems depends on how a target role uses AI. Judgment and creative direction count most where people work alongside AI as a thinking partner, which Claude Academy's career planning guide calls augmentation. Fluency in managing AI systems counts most where routine work is handed off completely, the pattern the guide calls automation.